A newsroom developer asked `claude-haiku-4-5@20251001` on Google Cloud's Vertex AI for a headline and got a short reply. He had allowed a length of 1000 and assumed the answer would fill it, so he suspects his setting was ignored.

The setting worked as designed. In the Anthropic Python SDK, the `max_tokens` parameter of `client.messages.create` is a safety limit on response length. It acts as a budget, and Claude doesn't treat it as a goal.

```python
message = client.messages.create(
    model="claude-haiku-4-5@20251001",
    max_tokens=1000,
    messages=[
        {"role": "user", "content": "Suggest a headline about the new tram line"}
    ]
)
```

Here `client` is an `AnthropicVertex` client. With `max_tokens=1000`, Claude writes whatever response it considers appropriate, however short. The limit matters only when a response would run past 1000 tokens, at which point Claude stops.